According to the metrics-review skill in Anthropic's product-management plugin, segment analysis often reveals that an aggregate metric masks important differences. Segment analysis means breaking a metric down by groups of users instead of reading only the total. The skill's illustration is a flat overall number, which might hide one segment growing and another shrinking.